**Drawing Zoom video frames in a Linux desktop window**

Putting Zoom video on screen in a Linux desktop app calls for different tools depending on the GUI toolkit. An app written with GTK renders through SDL2 / Cairo. An app written with Qt renders through QPainter / QImage. These pairings come from the table comparing Qt and GTK in "SDK Wrappers and GUI Integration", the guide on language wrappers and GUI apps for the Zoom Meeting and Video SDKs in the partner-built Zoom plugin, which Anthropic hosts in its knowledge-work-plugins repository.